**Q: I have a brokerage account with Questrade. Is there any way to hook it up to Claude?**

Yes. The Claude marketplace lists a plugin called Questrade, which connects Claude to your Questrade brokerage account. Its listing names three uses: checking your portfolio, getting real-time market data, and exploring trades. The summary line reads, "Connect Claude to your Questrade brokerage account to check your portfolio, get real-time market data, and explore trades." The plugin works through the Questrade MCP server, the component that gives Claude a set of named tools for the account. The listing is at claude.com/marketplace/plugins/questrade and has an "Add to Claude" link that opens in a new tab.